**Saved December 2026 rows in our database are lower than what the Claude Enterprise cost report returns now. Which set do I keep?**

Keep the fresh data. On December 22, 2026, Claude Enterprise cost and usage reports started showing some costs during the month instead of after it closes. Because of that change, totals for November and December 2026 could come out higher than in reports you had saved earlier. The difference did not come from new charges.

The remedy covered both months, so don't stop at December. Request November 2026 and December 2026 again through the Usage and Cost Analytics API or the Claude Enterprise Analytics API, then replace your saved rows with the new results.